The travel-booking app Wanderly has a trip assistant named "Milo," and travelers chat with it without ever seeing the word Claude. Its backend engineer assumes that Anthropic sees each traveler separately, since every traveler signs in with a personal account. Anthropic does not get that view by default. Every Claude API request is tied to the organization that makes the call. Requests from end customers, the people who use Claude through a company's product or platform, arrive under that same organization even when the name Claude is hidden.

User profiles are the Claude Platform feature that separates this traffic. The engineer creates one user profile per traveler and sends that profile's ID with every request made for that traveler. Anthropic can then tell one traveler's traffic from another's and from Wanderly's own usage.